**Q: I remember hearing that Cowork is never covered by Anthropic's BAA. Is that true for the desktop app?**

It depends on your configuration. In Claude Enterprise, Cowork in Claude Desktop is covered as an Eligible Service under versions of Anthropic's Business Associate Agreement (BAA) accepted after 12/2/25, provided the HIPAA configuration is applied to Claude Code (local mode) and Cowork (local mode). Local mode means a session running on a member's own computer, and the Primary Owner of a HIPAA-ready organization applies that setting to both products. Without it, Cowork in Claude Desktop is available to use but isn't covered. Cowork in the cloud is a different case and is excluded from the BAA.